**Q: What happens in growth-pulse when there's no way to tell which sales came from a campaign?**

Claude is told to say so. Attribution means tracing revenue back to the campaign that produced it, and the growth-pulse skill in Anthropic's Small Business plugin forbids inventing it. If a campaign's revenue can't be traced, the instruction is to state that the attribution is unavailable rather than assign revenue on a guess. The skill gives its reason in one sentence: "Fake attribution has moved real budgets." An owner reviewing campaign return may therefore see a campaign marked as lacking attribution instead of carrying an estimated revenue figure.